A bike repair shop's booking assistant defines its request to Claude in one Ruby file and sends it from another. So far the handoff has been a loose hash, and the developer wants a proper object that describes the whole request.

The Anthropic Ruby SDK supplies `Anthropic::MessageCreateParams`, a full params class for `anthropic.messages.create`. The developer builds an instance with the same fields the call takes, then expands it into the call with Ruby's double splat operator, `**`.

```ruby
anthropic = Anthropic::Client.new
params = Anthropic::MessageCreateParams.new(
  max_tokens: 1024,
  messages: [Anthropic::MessageParam.new(role: "user", content: "Hello, Claude")],
  model: Anthropic::Model::CLAUDE_OPUS_5_6
)
anthropic.messages.create(**params)
```

This is equivalent to writing `max_tokens:`, `messages:` and `model:` directly in the `create` call. Each message inside is an `Anthropic::MessageParam`, the typesafe alternative to a plain hash.